An insurance operations analyst needs to write up an idea and asks how long and how formal it must be. Anthropic's AI-native SDLC playbook gives an example of intent.md, the Markdown proto-spec written with Claude:

```markdown
# Intent: claims status self-service
Author: J. Ortiz (claims operations). Status: draft.
## Problem
Customers phone the contact center to ask where their claim is.
Handlers spend roughly a third of call time on status-only queries.
## Proposed outcome
Customers see claim status, next step and expected date in the portal.
## Affected users and systems
Claims handlers, portal team, claims-core API.
## Constraints
No new PII in the portal session. Existing authentication only.
## Open questions
Do third-party loss adjusters need access too?
```

The example opens with a title, followed by one line giving the author and status. Five sections follow: Problem, Proposed outcome, Affected users and systems, Constraints, and Open questions. Each holds a line or two of plain language, and the last one records something still undecided. The analyst can follow this shape, using her own organization's agreed template.